# Annotated trace: one response from the computer toolset, block by block

This trace follows an application using `computer_toolset_20260801`, the Claude API client toolset in which Claude requests desktop actions and the application performs them. The response holds four `tool_use` blocks: `left_click`, `key`, `left_click` and `screenshot`. The display is 1024x768.

**Block 1.**

```json
{
  "type": "tool_use",
  "id": "toolu_01A9r5kQm2LxWc7vT3nZ4bJs",
  "name": "left_click",
  "toolset_name": "computer",
  "input": { "coordinate": [500, 300] }
}
```

The dispatcher reads `name` together with `toolset_name`. It cannot use `input.action` as earlier tool versions did, because member inputs have no such field; `coordinate` and the other fields are unchanged. The point passes the test `0 <= x < display_width and 0 <= y < display_height`, so the executor clicks, sleeps 0.5 seconds for the UI to respond, and logs the action, parameters and result.

**Block 2.** The `key` call carries a `repeat` of 12. This optional count runs from 1 to 100. The handler presses the key twelve times, whereas an older handler that skips unknown fields would have pressed it once.

**Block 3.** The coordinate is `[1100, 300]`. Since 1100 is not below 1024, validation refuses the click before it runs, and the application treats it as the turn's first failure.

**Block 4.** Blocks execute in sequence and halt at the first failure, so no screenshot is taken. The block still receives an answer: `Not executed: an earlier computer action in this turn failed.`

**The reply.** All four `tool_result` blocks include `"toolset_name": "computer"` and contain nothing except `text` or `image` content. A loop that read only the first block would have ignored three calls. One that cannot yet run batches can limit Claude to a single action per turn through the tool parameters.